**One time limit instead of twenty**

In a recipe app's codebase, Sven counted twenty places that each enforce their own time limit on calls to Claude. He also found a hand-copied type for per-request settings. Separately, a teammate noticed an unfamiliar header about timeouts on outgoing traffic and asked where it came from.

The Anthropic TypeScript SDK accounts for all three. Version 0.6.1 (2023-08-23) allowed a default timeout to be set for clients and exported the `RequestOptions` type. Version 0.37.0 (2025-02-24) began sending the `X-Stainless-Timeout` header.

On 0.6.1 or later, Sven can set the default timeout on the client and replace his copied type with the exported `RequestOptions`. His teammate's answer is that the SDK's client sends `X-Stainless-Timeout`, a behavior that started with version 0.37.0.